**A teammate insists that Claude calls from Java can hang forever unless we configure something. True?**

That's mistaken. The Anthropic Java SDK gives non-streaming requests a default timeout of 10 minutes, so a call such as `client.messages().create(params)` times out at that point even if you configured nothing. Keep in mind that timeouts are one of the failures the SDK retries, up to two times by default. If 10 minutes doesn't suit you, change it for one request through `RequestOptions` or for every call through the client builder's `timeout` method. Streams follow a separate rule: once started, they fail after 5 minutes with no data.